An unchanged digest is what you need from the tool that moves a release of the MCP tunnel stack in Claude Enterprise into your own registry. Hold off on the transfer until you have verified the release where it is published, at its public addresses, since checking precedes copying. Then copy the release by digest. Any tool is suitable provided that the digest stays the same in the copy, and the named example is `crane copy`.